Two linked organizations under the same parent can return lists of enforced settings that do not line up row for row. If one list lacks a setting, the reason is that its administrators have no power to change it: the setting is governed by Anthropic policy, or the organization does not have it available. Code that defaults such a gap to "off" misreads the data. This omission rule governs the `settings` list from the effective organization settings endpoint of Anthropic's Compliance API.